An insurer's engineering group wants Claude Opus 5.6 for drafting internal policy manuals and would like to avoid having requests stored for a month. A neighboring team that handles medical claims asks to share the same workspace.

Claude Opus 5.6 is a Covered Model, so it requires 30-day data retention unless the organization qualifies to use it with zero data retention (ZDR). One route is Enterprise Frontier Safeguards (EFS). An organization that qualifies for EFS can set it up and use Covered Models under EFS ZDR, an arrangement that is in beta.

The claims team can't send its patient data there. Protected health information (PHI) must not be sent to a workspace that uses EFS, because EFS is not a HIPAA-eligible service and is not covered under a Business Associate Agreement (BAA).